**I edited my agent yesterday, but the scheduled runs still act like the old configuration. Don't deployments track the latest agent automatically?**

They don't. A scheduled deployment in Claude Managed Agents (beta) runs one specific version of its agent and holds on to that version even when the agent is later changed. To bring it forward, update the deployment and pass the same agent ID again in `agent`, which moves it to the agent's latest version. In the C# and Go SDKs the field is spelled `Agent`. You can see the version on a deployment run record, the entry written for each trigger attempt, which includes it like so:

```json
"agent": { "type": "agent", "id": "agent_01ghi789", "version": 3 }
```